The image name `tunnel-gateway` refers to the proxy in the current release of MCP tunnels for Claude Enterprise. It isn't the name found on older installs: chart 2, the Helm chart of the research preview, calls its proxy image `mcp-proxy`. A third case is a `3.0.0-alpha` release of the chart, which uses different values and image names. For an alpha release, contact the Anthropic account team for the steps before creating a token or upgrading.